**Once the Apollo plugin's prospect skill has its companies, how does it pick out the right people? I'm curious whether it searches all of Apollo or only those firms.**

Only those firms. To find decision makers, `/apollo:prospect` calls `mcp__claude_ai_Apollo_MCP__apollo_mixed_people_api_search` and sets `q_organization_domains_list` to the domains of the companies it has just enriched, which scopes the search to them. It narrows by role with `person_titles` and `person_seniorities`, both taken from your ICP, the ideal customer profile you described. As with the company search, `per_page` is set to 25.